`413 Payload Too Large` is the status that a webhook receiver or an intermediary MAY return to reject an oversized delivery under the MCP Events extension (SEP-3415, Final, created 2026-10-05). Oversized means larger than 256 KiB, the size that servers SHOULD keep delivery bodies at or under. An MCP server that gets a `413` MUST treat it as a non-retryable failure for that event, so it does not send the same event again.